A market research tool answers from the firm's own past reports, and the team never bothered with attribution because analysts know those reports well. Now they want Claude to look up current news on the web within the same request.

The reports reach the Claude API as `search_result` blocks, content blocks that hold your own text with a `source` and `title`. Adding the web search tool, which gives Claude current web content with cited sources, brings a condition: when it is enabled in the same request, all `search_result` blocks must have citations enabled.

Citations on these blocks are disabled by default, so the team's existing blocks need updating. Each report block gets this field:

```json
"citations": { "enabled": true }
```

The requirement covers every search result in the request, so none of the reports can be left with citations off while web search is enabled.